**The bootstrap address for Claude for Government**

The bootstrap address is the value that points Claude Desktop at Claude for Government. It is needed because a newly installed copy of Claude Desktop connects to claude.ai. Once the app has been given the bootstrap address, the agency's own settings are delivered to it when the user signs in.